**A colleague says a trailing slash makes an MCP server URI invalid. I think both forms are fine and it doesn't matter. Who's right?**

Each of you is partly right. RFC 3986 treats `https://mcp.example.com/` and `https://mcp.example.com` as valid absolute URIs, so the slash does not make the URI invalid. The choice still matters, though. For an MCP server's canonical URI, which clients send as the OAuth `resource` parameter, the MCP authorization specification (2026-07-28) says implementations SHOULD consistently use the form without the trailing slash for better interoperability. The exception is a resource for which the trailing slash is semantically significant.